**Q: Can someone show a Claude API request that switches the model to short answers mid-chat without breaking prompt caching?**

Leave top-level `system` byte-identical with its `cache_control` breakpoint, then add the new instruction after the history as a mid-conversation system message, a `messages` entry with `role: "system"`:

```json
"system": [{"type": "text", "text": "<stable core>", "cache_control": {"type": "ephemeral"}}],
"messages": [
  ...history,
  {"role": "user", "content": "..."},
  {"role": "system", "content": "Terse mode enabled - keep responses under 40 words."}
]
```

Here `...history` stands for your earlier turns. Nothing before the new instruction changes, so the cached prefix survives. The pattern needs a supporting model and platform; Claude Opus 4.8 supports it without a beta header, while Claude Sonnet 5 doesn't.